# Troubleshooting: "I tried Claude Code once and it hallucinated"

**Symptom.** A colleague ran one prompt in Claude Code, got an answer that looked invented, and stopped using the tool.

**Likely cause.** The trouble is usually context rather than the model.

**Fix.** Three actions typically resolve it:

1. @-mention the relevant files. An @-mention is a reference such as `@file` or `@directory/` placed in the prompt.
2. Run `/init`, which generates a `CLAUDE.md` file for the repository. The team's conventions and test commands can then be added to it.
3. Provide the actual error output instead of a description of it.

**Verify.** Take the colleague's original prompt and run it again with proper @-context.

**How to raise it.** The Claude Code champion kit advises against debating the general case with a skeptic. Acknowledge that the result was bad, offer a short reframe (here, that missing context is the usual cause), and suggest a single concrete demonstration on their own code. The re-run serves as that demonstration, and one good experience resolves most concerns.

**Related concern.** A colleague may also object that Claude Code "will make junior engineers weaker." The same acknowledge, reframe and demonstrate pattern applies. Used well, Claude Code is an effective explainer, and junior engineers should be encouraged to ask Claude about a file and its call sites, the places it is called from, before requesting any change. Run this prompt together, with a real file in place of `@file`:

```
Explain @file and where it is called from
```